Deciding whether the law requires board approval for an action is the attorney's job, and so is handling a director's conflict of interest. Advice on director fiduciary duties and on conflict resolution likewise falls outside what the drafting tool offers: "it flags conflicts, the attorney handles them." These limits are among those stated by the `/written-consent` skill, which drafts board and committee consents in the corporate-legal plugin of Anthropic's claude-for-legal GitHub repository.